Stage 3 of canva-creator, a skill in Anthropic's small-business plugin, is Canva design generation. It begins by re-reading the posting calendar and dropping any row whose `Path` is not `Canva (social)`, so email rows do not pass through. Designs are then produced one calendar row at a time, with 3 candidates per row or the number chosen during the pre-flight checks. Each row follows the same loop:

```
generate candidates → verify → export → visually check → retry failures → present → wait for owner pick → next row
```